Placement rules for `search_result` blocks, the Claude Platform blocks that hold citable developer content, differ between two products. The Messages API allows two positions: inside a tool result, or directly in a user message. Managed Agents allows one position, the tool result. A block placed straight into a user message is therefore a valid Messages API pattern but not an accepted Managed Agents pattern.